**Q: I was planning to set one tight company-wide spend limit in Claude Enterprise and call it done. Any reason not to?**

There is a serious one: when the organization-level limit is hit, all accounts lose access to Claude Enterprise. Anthropic recommends implementing limits at all three levels, which are the organization, groups (managed with role-based access controls) and individual users, and being careful with the organization figure. Think of it as the hard ceiling.

This matters especially around the migration from Standard and Premium seats to the single Claude Enterprise seat. An org-level limit previously set on usage credits carries over but then applies to all consumption, so a low cap may need raising beforehand. A $0 limit persists too and may block users immediately after migration.